**Q: If hundreds of people are all writing their own Claude skills, I'd expect a pile of duplicates pretty fast. How did Brainlabs deal with that?**

Brainlabs built a Claude-powered "skills auditor," which is itself a skill (a custom extension to Claude). It reviews every other skill in the media agency's library for duplication, overlapping instructions and token inefficiency, then proposes consolidations and rewrites. "The skills auditor checks: have you done this in a clean way, is it concise?" CTO Ben Vincent explained in Anthropic's case study. The mess came first: "We built it after versions 2, 3, and 4 of the library got unwieldy from over-enthusiastic agent creation across the company," Vincent said.